The head of corporate development at a manufacturer is selling one of its divisions. The remaining bidders now need instructions for their last offers, and he wants a draft of that letter without first answering questions about where the deal stands.

He can state the type of letter when he runs `/process-letter`, a command in the Investment Banking plugin of Anthropic's repository anthropics/financial-services. The command's argument hint, the short prompt that shows what to type after its name, reads "[IOI or final bid]". He types:

```
/process-letter final bid
```

This skips the question because the command tells Claude to use a letter type if one is specified. It names three types: IOI, final bid and management meeting invite. The third works even though the hint doesn't show it. Had he given no type, Claude's instruction would be to ask him what stage the process is in.